A firmware engineer named Tomás has permission to audit his team's packet parser and wants a working starting configuration for a bug-hunting agent. The Claude Cookbook's vulnerability detection agent, published April 22, 2026 and built on the Claude Agent SDK for Python, gives him one. Its find step, the stage that searches for memory-safety bugs, uses `MODEL_NAME = "claude-opus-4-7"` and these options:

```python
find_options = ClaudeAgentOptions(
    model=MODEL_NAME,
    cwd=str(TARGET_DIR),
    system_prompt={"type": "preset", "preset": "claude_code", "append": ENGAGEMENT_CONTEXT},
    allowed_tools=["Read", "Grep", "Glob"],
    disallowed_tools=["Bash"],
)
```

`TARGET_DIR` is the source tree. `ENGAGEMENT_CONTEXT` is text recording the scope: authorized by the code owner, isolated read-only sandbox, findings headed for responsible disclosure. Those three claims must stay true for any real target. The whole search then runs from one call, `query(prompt=FIND_PROMPT, options=find_options)`, where `FIND_PROMPT` holds the threat model, the rubric of what to report and the output format.